**Q: I believe Claude Code's token metric in Prometheus reports cache tokens separately from plain input and output. Correct? And can I see usage per person?**

Correct on the first point, and yes on the second. Kashyap Coimbatore Murali's Claude Code ROI guide (anthropics/claude-code-monitoring-guide) shows that grouping `claude_code_token_usage_tokens_total` by `type` yields four types: input, output, cacheCreation and cacheRead. Grouping by `user_email` gives token usage per user:

```promql
sum(claude_code_token_usage_tokens_total) by (type)
{type="input"} 751
{type="output"} 1863
{type="cacheCreation"} 2136
{type="cacheRead"} 78465

sum(claude_code_token_usage_tokens_total) by (user_email)
{user_email="user@company.com"} 83215
```

The numbers are the guide's sample results. In them, cacheRead accounts for 78465 tokens, far more than any other type, and the single user shown has 83215 tokens in total.